**How do I kick off a cloud recording from a Zoom Video SDK bot on Linux?**

Ask the SDK object for its recording helper, check that recording is allowed, and only then start it. The video-sdk/linux skill in the partner-built Zoom plugin, part of the anthropics/knowledge-work-plugins repository on GitHub, shows the pattern in C++:

```cpp
IZoomVideoSDKRecordingHelper* rec = video_sdk_obj->getRecordingHelper();
if (rec->canStartRecording() == ZoomVideoSDKErrors_Success) {
    rec->startCloudRecording();
}
```

Here `video_sdk_obj` is your Zoom Video SDK instance, and `getRecordingHelper()` returns an `IZoomVideoSDKRecordingHelper`. The result of `canStartRecording()` is compared against `ZoomVideoSDKErrors_Success`, and `startCloudRecording()` runs only when the two match. The session is recorded to the Zoom cloud.